**The `task.description` key in `TaskCreate` output**

`task.description` is an optional key in the output of the `TaskCreate` tool in the Python Agent SDK, holding the description that Claude Code saved for the new task. It requires Python Agent SDK 0.2.177 or later, and if you set the `cli_path` option, Claude Code v2.1.317 or later. Read this key to display the description, and use the streamed `tool_use` input when the key is absent:

```python
# output: TaskCreate output dict; tool_input: streamed tool_use input
if "description" in output["task"]:
    text = output["task"]["description"]
else:
    text = tool_input["description"]
```